Jaime DeLanghe has grappled with how to measure productivity since her early days at Slack. She notes that sending more messages may not mean people get more out of Slack: "More messages can mean people can't find what they need, or can't say what they mean the first time." Anthropic's article on Slack says measuring the value of AI looks similar and calls for measuring outcomes, not activity. Token usage tells you the lights are on, which is important to know but not sufficient.